**Q: Groups in Claude Enterprise look like a click-only feature in Organization settings. Am I stuck maintaining them by hand?**

No. The Admin API manages a Claude Enterprise organization's groups from code, together with its members. Anthropic's documentation files this topic under the name User management, so search for that term.

A group connects members to custom roles. Groups belong to the parent organization, the container that holds a company's linked Claude organizations, so keep that ownership in mind when you model them in your tooling.

Your program authenticates with an Enterprise Admin API key. That key manages the organization only through the APIs its scopes cover, so obtain one whose scopes fit the member and group work before you write the calls.